**Q: Windows user here. How do I point a Claude Code MessageDisplay hook at a `.ps1` file, and which flags matter?**

Register a command hook that launches the script through `powershell.exe`. MessageDisplay is the event that lets a script replace assistant text on screen, and this settings entry runs `.claude/hooks/plain-display.ps1` from your project:

```json
{
  "hooks": {
    "MessageDisplay": [
      {
        "hooks": [
          {
            "type": "command",
            "command": "powershell.exe",
            "args": [
              "-NoProfile",
              "-ExecutionPolicy",
              "Bypass",
              "-File",
              "${CLAUDE_PROJECT_DIR}/.claude/hooks/plain-display.ps1"
            ]
          }
        ]
      }
    ]
  }
}
```

`-ExecutionPolicy Bypass` lets PowerShell run the local script file, unless Group Policy blocks it. `-NoProfile` skips loading your PowerShell profile so the hook starts fast. Speed matters because in the terminal Claude Code waits for the hook to return before it displays each batch of lines.